**Auto mode's safety check on Bedrock Mantle**

Auto mode in Claude Desktop on 3P (third-party inference) includes a safety check that reviews Claude's actions and blocks the ones it judges risky. With Amazon Bedrock Mantle, Amazon Bedrock's Anthropic-native API surface, sessions ask the model provider to perform that review. Each request that asks for the review also describes the session to the provider, with details such as folder paths and a user name.